The Model Context Protocol (MCP) specification, version 2026-07-28, defines the authoritative requirements of the protocol. It is based on a TypeScript schema kept in the `modelcontextprotocol/specification` repository on GitHub, at the path `schema/2026-07-28/schema.ts`. MCP is the open protocol that connects LLM applications to external data sources and tools, and this specification is where its requirements are formally set out.